The stored connection-check result for a Claude Tag gateway stays as it was when an admin types in the same address a second time. The console tests the gateway again unless the admin skips the check, and continues to the bundle step afterward. Because rapid repeat checks get refused, note that this run adds to the count. This is how Federated agent access handles the same address entered twice in one organization.